The applicable endpoints for Claude Managed Agents (beta) data handling are three in number:

- `/v1/agents`
- `/v1/sessions`
- `/v1/environments`

All three carry the same status. They are not eligible for HIPAA, an exclusion that applies to all Managed Agents sub-features. They are also not eligible for zero data retention (ZDR), except for self-hosted Managed Agents under Legacy ZDR.